Formal queue, configurable flags and lighter-touch are the three supervision models a law school clinic can set during the cold-start setup of Anthropic's legal-clinic plugin, in the claude-for-legal repository. Whichever one was set keeps applying after a practice-area guide is added. Review gates in that guide, the rules on which work product goes to the supervising attorney, only adjust the model for one practice area and are no substitute for it. This limit applies to guides produced by `/legal-clinic:build-guide`.